A web app that puts its own video interface around a real Zoom meeting uses Meeting SDK Component View. In the partner-built Zoom plugin for Claude, that work is routed to two skills, `zoom-meeting-sdk-web-component-view` plus `zoom-oauth`. The routing comes from the plugin's `zoom-general` skill, in the anthropics/knowledge-work-plugins repository, where the scenario is titled Custom Meeting UI (Web) and links to `use-cases/custom-meeting-ui-web.md`.